While studying how companies run Claude on AWS, a trainee solutions architect gets stuck on a review question: under which option for building applications does AWS remain the only party processing the data, and who cares about that?

The option is Claude on Amazon Bedrock. Anthropic's on-demand webinar "Enterprise Transformation with Claude on AWS: Paths to Production" describes it as Claude served by AWS. The reason follows from that arrangement: because AWS serves Claude, AWS stays the sole data processor.

The webinar names three cases where this matters. They are regulated industries, strict data residency (rules on where data must be kept), and VPC-isolated workloads, meaning workloads confined to a virtual private cloud. The trainee's flashcard ends up with "served by AWS, sole data processor" on the front and those three cases on the back, filed under Claude on Amazon Bedrock.